Joining a session, leaving it and hitting an error are grouped under the comment "Session events" in the Zoom plugin's session-join example for the Zoom Video SDK on Linux. `BotDelegate`, the example's subclass of `IZoomVideoSDKDelegate`, handles each with its own override. A join arrives through `onSessionJoin()`, a departure through `onSessionLeave()`, and a failure, with both an error code and a detail code, through `onError`.

```cpp
virtual void onSessionJoin() override;
virtual void onSessionLeave() override;
virtual void onError(ZoomVideoSDKErrors errorCode, int detailErrorCode) override;
```